**Example: a JavaScript execution tool under model control**

A JavaScript execution tool shows what "model-controlled" means for tools in the Model Context Protocol (MCP). If you ask Claude to calculate the square root of 3 using JavaScript, Claude automatically decides to use that tool to provide the answer. It recognizes that code needs to be executed and selects the appropriate tool. The application does not prompt that selection, and neither does the user.